**Finding the Claude call inside a checkout trace**

An online store traces its checkout flow with OpenTelemetry, and one step of that flow asks Claude to summarize an order. The team wants that step visible in the same trace as everything else. Because Anthropic SDK spans can be viewed nested in an application's own traces, the request to Claude shows up in the team's observability platform within the checkout trace. The feature that provides this view is OpenTelemetry support in the Anthropic SDK, which has stable status.